# The Event Delegate in the Zoom Video SDK for Linux

An application built on the Zoom Video SDK for Linux learns about session events through a delegate: a class that derives from `IZoomVideoSDKDelegate` and is registered on the SDK object, `video_sdk_obj`, with `video_sdk_obj->addListener(new MyDelegate())`. Its callbacks include `onSessionJoin()`, `onSessionLeave()`, `onError(ZoomVideoSDKErrors errorCode, int detailErrorCode)` and `onUserJoin`. The video-sdk/linux skill in the partner-built Zoom plugin (anthropics/knowledge-work-plugins) uses these callbacks to start its media subscriptions.

Audio is started once the session has been joined. Inside `onSessionJoin()`, the skill obtains an `IZoomVideoSDKAudioHelper*`, confirms that the pointer is not null, and calls `startAudio()` and then `subscribe()`.

Video is subscribed one user at a time. `onUserJoin` receives a vector of the users who arrived, and the handler walks it with `GetCount()` and `GetItem(i)`, subscribing to each user's video pipe at 720p. The `videoDelegate` argument is the object that receives the video data.

```cpp
virtual void onUserJoin(IZoomVideoSDKUserHelper* pUserHelper, 
                       IVideoSDKVector<IZoomVideoSDKUser*>* userList) override {
    int count = userList->GetCount();
    for (int i = 0; i < count; i++) {
        IZoomVideoSDKUser* user = userList->GetItem(i);
        user->GetVideoPipe()->subscribe(ZoomVideoSDKResolution_720P, videoDelegate);
    }
}
```

Raw audio reaches the delegate through two callbacks. `onMixedAudioRawDataReceived(AudioRawData* data_)` carries all participants mixed together. `onOneWayAudioRawDataReceived(AudioRawData* data_, IZoomVideoSDKUser* pUser)` carries the audio of the single user given as `pUser`. The `AudioRawData` object holds PCM audio, whose bytes, length and sample rate are read with `GetBuffer()`, `GetBufferLen()` and `GetSampleRate()`.